The billing team at Leila's company wants extra scrutiny on its own code, but other teams object to having billing checks applied across the whole repository.

Code Review in Claude Code lets her scope the checks by directory. `REVIEW.md`, the file of review-only instructions, lives at the repository root. On a protected branch, most subdirectories can also have one, and it adds checks for changes under that subdirectory on top of the root file:

```text
your-repo/
├── REVIEW.md            # Root file
├── services/
│   └── billing/
│       └── REVIEW.md    # Adds checks for changes under services/billing/
└── src/
```

Leila protects the default branch before relying on the billing file and checks what a review reads for her branch setup. Certain directory names, such as `tests`, `generated` and `vendor`, are excluded, and Code Review skips a `REVIEW.md` in or below them.